**Finding out whether Claude allowed an embedded site**

Declaring a website for an MCP App doesn't guarantee that it loads, since Claude has to allow the origin for the connector. The script in the view, which is the app's UI as rendered in Claude, can check the outcome at run time. It waits for the connection to resolve and then looks at the host capabilities:

```js
await app.connect();
const origins = app.getHostCapabilities()?.sandbox?.csp?.frameDomains;
```

The allowed origins are in the `frameDomains` field under `sandbox.csp`, returned by `app.getHostCapabilities()`.